To watch Claude Cowork sessions event by event and in real time from an existing SIEM or observability platform, an administrator needs a way to export the session data there. That export is the job of an OTEL (OpenTelemetry) endpoint, which the organization sets up as part of deploying Claude Cowork. One caution applies: if the organization runs a parent-child setup, a sandbox test comes before anything else.